**Retrieving a Claude environment with AWS credentials**

AWS credentials can authenticate a request for one environment when the request is SigV4-signed. The curl form uses `--aws-sigv4 "aws:amz:$AWS_REGION:aws-external-anthropic"` and `--user "$AWS_ACCESS_KEY_ID:$AWS_SECRET_ACCESS_KEY"`. It also sends `x-amz-security-token: $AWS_SESSION_TOKEN` and `anthropic-workspace-id: $ANTHROPIC_AWS_WORKSPACE_ID` as headers, together with `anthropic-version: 2026-10-21` and `anthropic-beta: managed-agents-2026-04-01`. The target URL is:

```
https://aws-external-anthropic.$AWS_REGION.api.aws/v1/environments/$ENVIRONMENT_ID
```

That combination is how the Claude API's beta Get Environment endpoint is called on Claude Platform on AWS.